A platform engineer is reading up on how requests to her team's Grafana instance should be formed before she connects an agent to it. She wants to know the base address and which headers each call needs.

Anthropic's claude-tag-plugins GitHub repository holds plugins that connect @claude to common SaaS services, one plugin per service. Its Grafana plugin includes a skill named grafana-api, which contains an endpoint reference for the Grafana HTTP API. According to that reference, all requests go to `${GRAFANA_URL}` with these headers:

```
Authorization: Bearer ${GRAFANA_TOKEN}
Content-Type: application/json     # on any request with a body
```

The bearer token identifies the caller. The `Content-Type` line applies only when a body is sent, so she adds it to a `POST /api/ds/query` call and can leave it off a bodiless `GET /api/search`.